Retirement dates for Claude models are not the same everywhere, since partner-operated platforms decide their own schedules. On the platforms Anthropic operates, Claude Opus 4, Claude Opus 4.1, Claude Sonnet 4, and Claude Sonnet 4.5 are already retired. For desktop control, those four models and Claude Haiku 4.5 use one beta version of the computer use tool. Its header is `computer-use-2025-01-24`, and its tool type is `computer_20250124`.